Two leads at a scientific software lab disagree. One wants to list every unwritten assumption in their old code before porting it to a new language, and the other wants to translate first and see what turns up.

Anthropic's July 16, 2026 article on large-scale code migrations with Claude Code shows each approach in practice. The list is called a gap inventory: a file capturing implicit knowledge, at places where code must be refactored rather than just translated because the new language has different requirements. Jarred Sumner, porting Bun from Zig to Rust, inventoried the gaps up front, which is the approach the article's six-step process follows. Mike Krieger, porting Python to TypeScript, translated first and created the inventory by auditing afterwards. The article notes that a team may need to do both.